**A limit of the TRES Finance Asset Roll Forward report**

Asset Roll Forward, a TRES Finance reconciliation report on asset movement, is summary-level only. It does not contain individual transaction dates. The catalog of tres-report-advisor, the skill in the TRES Finance plugin for Claude Code that recommends which TRES report to use, gives an instruction for this gap: if the user needs transaction detail, the Transaction Ledger report should be exported as well.